Claude Code falls under legacy zero data retention (Legacy ZDR) when it runs on API keys issued to a Commercial organization. "Commercial" here means an organization under Anthropic's Commercial Terms of Service, which is different from a consumer Claude account. One category of data is carved out: if metrics logging is enabled in Claude Code, productivity data such as usage statistics is exempt from Legacy ZDR and may be retained. Claude Code on Claude Enterprise is not part of this arrangement and has a separate ZDR offering.